**Do I need a new key to delete Claude Tag sessions?**

*We already have a Compliance Access Key that we use for deleting chats and files. I assumed Claude Tag needs its own separate permission.*

It doesn't. Deleting a Claude Tag session through the Compliance API (Enterprise plan, API enabled, delete endpoint in beta) requires a Compliance Access Key carrying the `delete:compliance_user_data` scope. That one scope covers chats, files, projects, and code artifacts as well, so if your current key has it, the key can already delete Claude Tag sessions. For a key you haven't made yet, a primary owner or organization owner picks the scope at the time the key is created.